If a `file` or `github_repository` resource is rejected for a Claude Managed Agents (beta) session, check which kind of environment the session uses. One environment type refuses both and permits only a `memory_store` resource, supplied at session creation. That type is the self-hosted environment, whose `config` is the bare object:

```json
{"type": "self_hosted"}
```